Buyers of carbon removal pay for something they never physically see but that can be tracked and measured, which makes trust critical. Anthropic's case study says better data quality strengthens that trust, and that quicker verification gets verified credits to major corporations sooner so their sustainability commitments are met on schedule. Both effects are described as results of the Claude-based verification work at Charm Industrial.